Between Canada and Europe, Europe was the earlier of two 2024 launches by Anthropic. The European launch took place in May 2024, while the Canadian one came afterward, in June 2024. In both regions the products that Anthropic released were the same pair: the Claude iOS app and Claude.ai.